**Once the Pitch Agent managed agent finishes a run, where do I find the deck and the spreadsheet?**

The Pitch Agent managed-agent template in the anthropics/financial-services repository puts two artifacts in the `./out/` directory:

```
./out/pitch-<target>.pptx
./out/model.xlsx
```

The `.pptx` file is the pitch deck, and the `.xlsx` file is the model. They are produced via `pptx-author` and `xlsx-author`. Note the naming: the deck's filename contains a `<target>` placeholder, the same term that appears in the template's steering event `Build pitch book: <target> / <acquirer>, thesis: <text>`, while the model's filename is simply `model.xlsx`.